**Advisor tool: a server tool for mid-generation consultation**

The advisor tool is one of the Claude API's server tools, the group that runs on Anthropic's infrastructure without handler code in your application. It involves two models. The executor is the faster model. The advisor is the higher-intelligence model. The tool lets the executor consult the advisor in the middle of generation.